One `catch` block can cover both network trouble and error statuses when PHP code calls the Claude API through the Anthropic PHP SDK. A connection that cannot be made leads the SDK to throw an exception, and so does a response with a status in the 4xx or 5xx range. These exceptions are subclasses of one shared parent, so the type to name in the block is `Anthropic\Core\Exceptions\APIException`.